Priyanka maintains an internal dashboard for her company's platform team. One panel needs to show the details of a single MCP tunnel whenever someone pastes in its ID, and a colleague pointed her to an organization-level address he remembered from an older script.

That address is Get Tunnel, a beta endpoint of Anthropic's Admin API: `GET /v1/organizations/tunnels/{tunnel_id}`. It does what her panel needs, since it retrieves one tunnel in the caller's organization by its ID. The catch is that the endpoint is deprecated and will be removed after a migration window. A dashboard built on it today would stop working once the removal happens.

Because her panel is a new integration, Priyanka should build it on `/v1/tunnels` on the Claude API, which supersedes Get Tunnel. The older script her colleague remembered can keep calling the Admin API endpoint only until the migration window ends.